**Effort: which migrations to Claude Opus 5.6 change it**

Effort has a default of `medium` on Claude Opus 5.6. That is one level under the `high` default of Claude Opus 5, 4.8, 4.7, 4.6 and 4.5, Claude Sonnet 5.5 and Claude Sonnet 5. Code from those models that omits effort keeps its level only by setting `output_config.effort` (Java and PHP: `outputConfig.effort`; C# and Go: `OutputConfig.Effort`) to `high`. You can also test several levels.

```json
{
  "model": "claude-opus-5-6",
  "max_tokens": 4096,
  "output_config": { "effort": "high" },
  "messages": [{ "role": "user", "content": "..." }]
}
```